# What carries over when a Claude Team organization becomes Enterprise

How much survives a move from the Claude Team plan to the Enterprise plan depends on whether the same organization is upgraded. An upgraded organization keeps its chat history and conversations in full, its projects and shared content, and its user memberships and roles, together with some settings. This is why Anthropic recommends the upgrade path over creating a new Enterprise organization, where everything must be built from scratch.

Content and access to content are separate matters. A capability can be switched off after the migration while the data behind it remains. Suppose a Team plan had skills enabled and members wrote custom skills. Skills are off by default on Enterprise, yet those custom skills are retained in the organization and become available again once an admin re-enables skills. Turning on any other default-off capability likewise brings back its existing content, so nothing has to be recreated.

Prepaid usage also transfers. If the organization purchased usage credits for its Team plan, the unused balance rolls over to the new usage-based Enterprise plan, on which usage is billed according to actual consumption.

Payment details carry into the self-serve upgrade flow as well. The information from previous Team plan payments is already saved there and can be edited with the pencil icon. The migration to self-serve Enterprise accepts only credit card payments; debit cards and bank transfers join credit cards as options after the migration is done.